**Q: We run Claude for Outlook through Amazon Bedrock, and the setup wizard generates our manifests. We also want our own Entra app. Do I hand-edit the generated XML to add the client ID?**

Hand-editing isn't the route for your setup. When you deploy Claude for Outlook through a third-party platform and produce your manifests with the setup wizard, give the wizard your Entra application's client ID as `graph_client_id` instead of changing the file.

This holds for third-party platform deployments generally, such as an internal LLM gateway, Amazon Bedrock, Google Cloud Vertex AI, or Microsoft Foundry, as long as the wizard generates the manifests. The client ID is on the application's Overview page in the Microsoft Entra admin center.